**`system_prompt` on `ClaudeAgentOptions` as a tool search hint in Python**

`ClaudeAgentOptions` in the Python Claude Agent SDK takes a `system_prompt` argument, which you can use to describe tool categories for tool search, the on-demand discovery of tool definitions. Pass a dictionary with `"type"` set to `"preset"`, `"preset"` set to `"claude_code"`, and `"append"` holding your text. The appended sentence joins the preset's prompt and does not replace it.

```python
from claude_agent_sdk import ClaudeAgentOptions

options = ClaudeAgentOptions(
    system_prompt={
        "type": "preset",
        "preset": "claude_code",
        "append": "You can search for tools to interact with Slack, GitHub, and Jira.",
    }
)
```